Subdirectory `CLAUDE.md` files in Claude Code load on demand rather than at session start. Because of that timing, they don't appear in the breakdown from `/context`, the command that lists what occupies the session's context window. When a memory file is missing from that breakdown, check its location against the rules for how `CLAUDE.md` files load.